Several Kubernetes clusters on one Claude Enterprise MCP tunnel can share a certificate authority (CA) instead of each making a new one. As long as the existing CA is active on the tunnel and setup hasn't refused it, take its two files, `ca.crt` and `ca.key`, and leave out the steps that create the CA and add it to the tunnel. This reuse holds for a CA made earlier for the "Your own CA" option.